**Q: Who pays when people use my App Attest app to talk to Claude, and are there workspaces it won't work with?**

Usage is billed to the workspace you select from the **Workspace** dropdown menu when you create the app integration, the Claude Console record that registers your iOS or macOS app for App Attest. An integration belongs to one workspace only, and that choice is fixed once the integration exists.

There is a workspace condition: App Attest doesn't work in a workspace with Anthropic Human Review turned off. Before you click **Create app integration**, confirm that the workspace you want has that setting on and that it's the one you intend to have billed.